**Which flag do I pass to Helm so tunnel setup signs a cert with our new CA, and is it safe to try out?**

The flag is `setup.force=true`. For a Claude Enterprise MCP tunnel whose `certificates.caSecret` now names your new CA's Secret, upgrade at the chart version and digest from your records:

```bash
helm upgrade mcp-tunnel \
  oci://us-docker.pkg.dev/anthropic-public-registry/charts/tunnel:<chart-version>@<chart-digest> \
  -n mcp-tunnel \
  -f values.yaml \
  --set setup.force=true
```

Argo CD users instead run one full sync with `setup.skip: false` and then return it to `true`. Don't treat this as a trial run. It puts the new certificate in service, and `helm rollback` won't reverse it. An Owner should already have added the new CA to the tunnel, and the step is repeated in each cluster.